An admin may set a managed MCP server to "Off" in the Enterprise Admin Console and then find that members can still use it from Excel or Outlook. This is expected in the Claude for Microsoft 365 add-in, which treats such a server the same as all the others. Each member has a switch for it in the "Connectors" menu. The console setting involved is the server's "Default state", and the add-in ignores its value.